**Three places to look for lost time in a Claude API application**

Before changing anything to make a Claude API application faster, a developer needs evidence of where the wait comes from. Three sources supply that evidence, and they are best consulted from cheapest to most expensive.

The first is the application's own timing logs. If the application records a timestamp for each API call and keeps the `usage` object that comes back with each response, those records can be rolled up per task, where a task is one completed piece of work that may span several calls. The result is real latency data, and reading it involves no API spend because the calls have already been made.

The second is the code, which is also unbilled. The request-building code and the agent loop (the loop that calls the model, runs tools and calls the model again) answer questions that no log can. They show what each call sends and whether that content is cached, how many calls make up a task and what happens between them, what the model writes, including its thinking, and what the user is looking at during the wait. These structural facts have no other source.

The third is a timed baseline run, in which the current setup is executed and timed. It makes real API calls, so it is billed and should wait for approval of the spend.

The sources also differ in the kind of number they can support. A figure in seconds has to come from timing, whether logged or newly measured. Reading code alone supports only a relative ranking, so an untimed change is sized as largest, medium or small and cannot be mistaken for a measurement.